Two teams at a furniture marketplace hit the same wall while trying to rerun the initialization step for their assistants' links to internal systems. For one team the step never runs, and the other team has no working credential for it.

Both operate Claude Enterprise MCP tunnels, and the causes differ. The first team deploys with `kubectl apply`, which requires your own server certificate as the certificate option. Under that option setup doesn't run, so there is nothing to repeat.

The second team needs setup to add its certificate authority (CA) to the tunnel, a job that takes a token, and it has no valid one. The fix is to run setup with a new token instead of simply running it again. An Owner creates that token for the tunnel under **Setup tokens**. On a research preview tunnel, this guidance holds from release 3.0.0.